A game developer with a very large repository wants to know whether merely starting Claude Code sets git to work in the background. For the diff mod, the built-in plugin whose `/diff` command shows a session's uncommitted changes in a pane, the answer is no: it runs no git at the session's start, matching the built-in panel's timing.

At the start, the mod only asks `vcs.detect` for the git root its directory is under. The first git command is one `git rev-parse`, run at that root when something first needs the repository. That is either the developer typing `/diff` or the first edit that may open the pane.

The result is remembered even when it is negative. An answer of no repository is kept until `/clear` or `/resume` forgets it.